**Q: Which specific programs does Anthropic point to for open-source security? Anything I can apply to?**

Claude for Open Source is the one that takes applications: Anthropic's cybersecurity solutions page invites readers to "Apply through Claude for Open Source." Two other items are listed with it. One is Anthropic's CVD policy, where CVD stands for coordinated vulnerability disclosure. The other is Anthropic's work with the Linux Foundation. All three sit under Anthropic's commitment to supporting open-source security, in which it says it extends access to capable models, funds foundations, and discloses vulnerabilities responsibly when Claude finds them.